**`permission_mode="plan"`**

`permission_mode="plan"` is the argument that switches on plan mode when passed to `send_query()`, the Python wrapper around the Claude Agent SDK loop in the Claude Cookbook's chief of staff example. In plan mode the agent comes up with a plan for the user to approve before it takes any action. The final demo ships with this argument commented out:

```python
result, messages = await send_query(
    "/budget-impact hiring 3 senior engineers. Save your insights by updating the 'hiring_decision.md' file in /output_reports or creating a new file there",
    # permission_mode="plan", # Enable this to use planning mode
    output_style="executive",
)
```

Left like this, the agent acts directly.